Each week a risk officer at an insurer checks the same handful of forecasting questions. She would like them gathered in one view, with stale ones removed and a way to look up new ones, and she would like to handle this from Claude.

Mantic, which the Claude marketplace lists under "Explore judgemental forecasts", names five dashboard and search tools. The dashboard tools are `list_dashboards`, `add_question_to_dashboard` and `remove_question_from_dashboard`. For looking things up there are `search_dashboard_questions` and `search`.

Her wish list lines up with those names. Gathering questions corresponds to `add_question_to_dashboard`, clearing out old ones to `remove_question_from_dashboard`, and looking questions up to the two search tools. According to its listing, Mantic helps users find forecasting questions and explore curated dashboards. She can install it from the Mantic marketplace page through "Add to Claude".